Ravi designs the interface for a home-renovation app. When its Claude-powered agent needs the homeowner to pick a tile, he wants a clear prompt with choices and a pause until she answers. His teammate, who debugs sessions, wants a record of exactly what the agent did.

Dedicated tools, each defined for a single action with typed arguments, serve both needs, according to Anthropic's April 2, 2026 article on agent harness design. For UX, a tool is useful when an action must be presented to a user: it can be rendered as a modal to display a question clearly, give the user multiple options, or block the agent loop until the user provides feedback. For observability, a typed tool gives the harness, the software that handles Claude's tool calls, structured arguments it can log, trace and replay.